**Q: New to Claude Code plugins. How do I see what I have installed from the shell? I also tried `--available` and nothing changed.**

Run `claude plugin list` in your shell, outside a Claude Code session. It shows your installed plugins with each one's version, scope, and status. Add `--json` to get the list as JSON.

The flag you tried did nothing because `--available` has no effect without `--json`. The same is true of `--data-size`. Pair either of them with `--json`:

```bash
claude plugin list
claude plugin list --json
claude plugin list --json --available
claude plugin list --json --data-size
```

`--available` adds marketplace plugins that aren't installed or are installed only for other projects, and `--data-size` measures the plugins' saved data directories.